**Q: We copied a config template from another team, and it sets `anthropic-workspace-id`. Our Claude key is tied to just one workspace. Harmless to leave that line in?**

Only if the value is your key's own workspace. A Developer API key scoped to one workspace works nowhere else, so its requests don't need the `anthropic-workspace-id` header. The header is still checked when present: it must name the workspace that the key belongs to.

If the template carries the other team's workspace ID, the request targets a workspace outside your key's reach, and the Claude API returns a 404 `not_found_error`. You have two clean options. Remove the header, or replace the value with your key's workspace ID, which the **ID** column of the Claude Console's Workspaces page shows.